**Decision guide: getting office files, CSVs and datasets to Claude**

The `document` content block of the Claude Messages API takes PDFs and plain text. Other formats need a different route, and the right one depends on what the file holds and what you want done with it.

*You want a .docx or .xlsx file read as text.* The `document` block doesn't support either format. Convert the file to plain text and put the resulting text directly in your message, in a `text` block together with your instruction.

*The .docx file contains images.* Convert it to PDF first and rely on Claude's PDF support. That route brings built-in image parsing, and it lets you use citations from the PDF document.

*The file is already plain text, such as .csv or .md.* Two options work. You can read the file and include its content in the message, or you can upload it through the Files API (Anthropic's storage for files that you reference by `file_id`) with the content type set explicitly to `text/plain`.

*You want a dataset analyzed instead of read.* Upload it through the Files API and pass it to the code execution tool with a `container_upload` block:

```json
{"type": "container_upload", "file_id": "file_011CNha8iCJcU1wXNR6q4V8w"}
```

A single CSV can fall under either of the last two cases. A short table that you want described can travel as text, while the same format meant for data analysis or visualization belongs in a `container_upload` block.